A Claude for Government rollout on Windows should install Claude Desktop machine-wide, and there are two ways to provision the `.msix` package that way. In the first, a management system such as Configuration Manager or Intune does it from the system account, for all users. In the second, an administrator opens an elevated PowerShell session and uses `Add-AppxProvisionedPackage` or its DISM equivalent.